A DevOps specialist at a media company needs to change one setting on an existing external key config. He doesn't want to resend the other fields, and afterward he wants to check the config against his company's key management service.

Two of the Claude API's Organization endpoints handle this. Update External Key partially updates an external key config, and omitted fields are left unchanged:

```
POST /v1/organizations/external_keys/{external_key_id}
```

He can therefore send only the field he is changing. Validate External Key then validates the config against the customer's KMS (key management service), which in this case is his company's:

```
POST /v1/organizations/external_keys/{external_key_id}/validate
```

Both requests use POST and take the config's ID in place of `{external_key_id}`; the validation path adds `/validate` at the end.